Every night, Deepak's job wipes a database table and downloads again all the cases about flagged messages that Anthropic has sent his company. He would prefer to fetch only what changed.

The Claude API's beta List Review Cases endpoint (`GET /v1/compliance/review/cases`) supports this kind of sync. Deepak stores the largest `updated_at` he has read and sends it as `updated_at[gte]`, sorted by `updated_at` ascending. That finds new cases, newly closed cases and cases with a new notice.

```bash
curl -g "https://api.anthropic.com/v1/compliance/review/cases?updated_at[gte]=$LAST_UPDATED_AT&order_by=updated_at&order=asc" \
    -H 'anthropic-version: 2026-10-21' \
    -H "Authorization: Bearer $ANTHROPIC_API_KEY"
```

His job reads every page and matches results to stored rows by `id`, since cases slightly older than the given time are returned too. It saves the new largest `updated_at` only after the last page. An Admin API key with the `read:compliance_review_cases` scope can make the call.